**The Zoho Mail MCP connector: reading, organizing and sending mail**

Zoho Mail is one of the entries in the Claude marketplace on claude.com, where it appears at `claude.com/marketplace/plugins/zohomail` with an "Add to Claude" option. The listing calls the product both the Zoho Mail MCP Server and the Zoho Mail MCP connector. Under either name, it is the link that lets an AI assistant work with email and mailbox data when a person asks in natural language, meaning ordinary sentences.

The listing describes two groups of abilities. The first group covers four actions: searching, reading, organizing and managing. These apply to emails, folders, contacts and related mail activities, so the connector's reach extends past individual messages to the folders in a mailbox and to its contacts.

The second group concerns acting for the user, and it carries a condition. In the listing's words: "With the required permissions, it can also send and manage emails on behalf of users." Sending is therefore a conditional ability of the Zoho Mail connector. An accurate summary of the product keeps that condition attached, because the listing ties acting on a user's behalf to those permissions being in place.

Taken together, the description has three parts: natural language is the way of asking, mailbox data such as emails, folders and contacts is the material, and the required permissions are the precondition for sending and managing mail in a user's name.